To make Claude API access depend on a tag that the workload passed when requesting its token, or on the token's `org_id`, a developer adds a Common Expression Language (CEL) `condition` to the Workload Identity Federation (WIF) rule. The condition can match `request_tags`, `org_id`, `aws_account`, and `principal_id`. AWS STS `GetWebIdentityToken` tokens carry these under one claim, named `https://sts.amazonaws.com/`.